**Which model is Claude Code's "small/fast" model on Bedrock if I haven't configured anything? I figured it had to be a Haiku.**

On the Amazon Bedrock Invoke API it's a Sonnet. The small/fast model is the one Claude Code uses for background tasks such as generating session titles. When no pinning variables are set, that role goes to Sonnet 5.6, which in a `us-*` region looks like `us.anthropic.claude-sonnet-5-6`.

Your guess matches the usual arrangement, since the small/fast model is normally Haiku-class, but Haiku may not be enabled in every Bedrock account or region. Also keep in mind that on the Invoke API your region can keep you on an older model version, so you may not be running Sonnet 5.6.